Priyanka leads a four-person team that builds inventory software for bakeries. Some of her developers run their Claude Code work in the cloud, while others run it locally. Before suggesting that everyone try speaking to Claude, she wanted to know whether the option would reach only half of the group.

Both setups are covered. Voice conversations in Claude Code on web and desktop work in cloud sessions and in local sessions, so nobody on Priyanka's team has to switch session type in order to talk with Claude. The way to start is to select Talk to Claude in the session, after which Claude Code does what the developer asks and reports back.

One condition applies to all of them: voice is in beta, on Pro, Max, Ultra, and Team plans. Priyanka's company is on Team, which is among the four.